Claude for Legal artifacts, the interactive legal tools Anthropic introduced on October 28, 2026, can be rolled out across an organization with help from two places. Organizations can talk to Anthropic's sales team or work with an implementation partner. The partners Anthropic named include Accenture, AnswerRocket, Caylent, Deloitte, KPMG, Lazer, Perficient, phData, Protiviti, Provectus, PwC, Sia Partners, and Tenex.